**Q: I figured the QuickBooks plugin is limited to the top Claude plans. Is it? And how do I get it?**

A: It isn't limited that way. At its launch on December 8, 2026, Anthropic made Intuit QuickBooks in Claude available in the U.S. on all Claude plans. The plan that can matter is the one on Intuit's side, because some features depend on your QuickBooks plan. To get started, install the plugin from the Claude Marketplace, then connect your existing QuickBooks account or create a new one. A setup guide walks through the steps. Once connected, you can try a question such as "Which customers owe me money?"